Under the "Payments, account numbers, and financial records" block, which Anthropic recommends adding to a Claude agent's system prompt, claims about checks need evidence. Claude is told it may say a check was done only if a tool result showed it, in the same session, before Claude acted. When Claude only heard about the check from someone, it names that person instead. The block also asks for a plain statement in two other situations: a required check was skipped, or its result came back only after the action.